Kwame hosts an open MCP server with no login, and a user asked him to POST events to her URL. It looked like a small addition.

The MCP Events Extension (SEP-3415, 2026-10-05) rules it out for his setup. Webhook delivery uses `events/subscribe` and `events/unsubscribe`, and both MUST be called with an authenticated principal, the server's identifier for the caller. Servers MUST reject calls without an authorized principal with `Forbidden`. Without a principal in the subscription key, only `(delivery.url, name, arguments)` remains. That tuple is guessable, so any caller could unsubscribe another tenant or rotate its signing secret.

Kwame has two routes. He can add authentication and then offer webhooks. Or he can stay unauthenticated and offer poll (`events/poll`, request/response) and push (`events/stream`, a long-lived request), both of which unauthenticated servers may provide.